Power users, as Anthropic's guide "Deploying Claude across your organization" describes them, are the early adopters experimenting with Claude Cowork in their day-to-day work. Most of them already use AI for chat. The guide recommends finding these people in Month 1 of a rollout and treating them as the first pilot leads. It also advises letting them surface the Claude Cowork use cases that matter to their own function instead of prescribing use cases from above.